**Q: I always believed the top-priced model is the slowest. Would swapping Claude Fable 5.2 for Opus 5.6 speed things up?**

A: The comparative latency ratings don't separate those two: Claude Fable 5.2 and Claude Opus 5.6 are both rated moderate. For a quicker tier, look at Claude Sonnet 5.6, rated fast, or Claude Haiku 5.5, rated fastest. These labels rank the models relative to the current lineup and aren't timing figures. The latency you actually see depends on prompt length, output length and thinking effort. On that last point, Claude Fable 5.2 defaults to `high` effort on the Claude API, while Claude Opus 5.6 defaults to `medium`.